The Meeting SDK Electron runbook, a preflight checklist in the partner-built Zoom plugin of Anthropic's knowledge-work-plugins repository, sets an order for user interface work. It advises starting with the default/full UI and switching to a custom UI only once joining and starting meetings is stable. The advice appears in the runbook's first step, where the developer confirms the integration surface of the Electron app.